**The generic `Could not update your spend limit` message**

`Could not update your spend limit`, with no reason after it, is what Claude Code shows when a spend limit change fails and the server supplies no reason, as with a dropped connection. Retry, since the failure may be transient. Before v2.1.216, Claude Code used this generic form for every failure. On v2.1.327 or later, the generic form starts `Could not remove your spend limit` if you were removing the limit.